Since her company added Claude to Slack, Nadia has wanted to know how much usage comes from people asking questions and how much from Claude working unprompted.

Claude Tag is the name of Claude in Slack, and the Claude API's Get Token Usage By Dimension endpoint (beta; `read:analytics` or Admin API key) splits its usage by spend category:

```
GET /v1/organizations/analytics/usage?starting_at=2026-05-01T00:00:00Z&group_by[]=claude_tag_category
```

The value `engaged` means a person addressed Claude in a channel or thread, and `proactive` means Claude responded without being addressed. `scheduled` means a scheduled routine ran, `monitoring` means Claude was watching a channel it was asked to monitor, and `dm` covers direct messages with Claude.

Usage that is not Claude Tag has a null `claude_tag_category`. New categories may be added over time, so Nadia's report should tolerate values beyond these five.